**In the desk_agent eval from Anthropic's latency cookbook, what is the assistant meant to follow when an adjuster wants a payout number with the customer still on the phone?**

It follows Section 9, "Desk Settlement Procedure (Live Calls)", of the policy manual for Acme Insurance, the made-up insurer behind the desk_agent eval in the claude-cookbooks repository. The procedure applies when an adjuster asks for a settlement figure on a first-party physical damage claim while the customer is on the line. The desk assistant works the steps in order and uses only facts in the claim file. Sections 1 to 6 of the manual supply the tables and definitions, and wherever they leave room for interpretation, Section 9 controls.